To record that an organization trusts an outside OIDC identity provider for the RFC 7523 jwt-bearer grant, the Claude API keeps a registration of that provider. Such a registration is called a federation issuer, and the API object describing it is `FederationIssuer`. In JSON responses its `type` field reads `"federation_issuer"`, as the example output of the Archive Federation Issuer endpoint shows.